**Which advisor prompt for a Haiku agent that both codes and looks things up?**

*My Claude Haiku 4.5 agent splits its time between editing code and retrieving information. Which system prompt should steer its calls to the advisor tool?*

Two options work for the advisor tool, the beta Claude API feature that lets an executor model consult a stronger model. The simple one is keeping Anthropic's standard suggested blocks (timing guidance plus how to weigh advice). The other is switching to the alternative Haiku coding block only when a workload-type signal that your application already computes marks the job as coding.

Avoid applying the Haiku block across the board when lookup or retrieval is substantial. Close variants gained about 7.5 percentage points on an internal coding benchmark but lost about 4 on a browse-comprehension one.